**`output_config` and Structured Outputs in the Anthropic C# SDK**

`output_config` is where the Anthropic C# SDK began sending the message format in version 12.3.0, released on 2026-01-29. That release migrated the format away from `output_format`. Version 12.3.0 also added support for Structured Outputs in the Messages API, following the structured outputs beta that version 12.0.0 had supported since 2025-12-10.